An esports tournament platform updated a leaked credential in its secrets tool, and now the on-call engineer is considering deleting pods one at a time to pick it up. The Helm chart has a value for that.

On a Helm install of an MCP tunnel in Claude Enterprise where a secrets tool writes the connect token, the existing Secret stays. The engineer has the tool write the new token, confirms that the Secret holds it, and makes sure the leaked token is never written back. Then he changes `tunnel.tokenVersion` in `values.yaml` to any new value and applies the change, which restarts the pods. The replacement is done when no old pod is left and every new pod is Ready, which on Helm means connected to Anthropic.